An engineering lead weighing whether to keep building on Claude Fable 5 may ask for evidence of how the model was evaluated for safety. A security team at an organization verified for Claude Mythos 5 may ask which deployment decisions were made for that model. Both requests lead to one document from Anthropic, because it covers safety evaluations and deployment decisions for the pair: the Claude Fable 5 and Claude Mythos 5 system card, at https://www.anthropic.com/claude-fable-5-mythos-5-system-card.